How many tools with schema enforcement can one Claude API request carry? The count that matters is the number of tools with `strict: true`, and it may not go above 256. The API limits complexity because it has to compile JSON schemas, and compile time grows as they get more complex. That cap is the sole explicit limit among the schema complexity limits of structured outputs. Claude 5.5 and earlier models follow some different rules and limits.